A short script converts saved Claude API requests into Terraform syntax at a translation bureau, swapping colons for equals signs. Its author hopes to migrate a dozen agent definitions this way in an afternoon.

The conversion can't be trusted, because resources in the Anthropic Terraform provider (`anthropics/anthropic`, in beta) can have different shapes from API request bodies. An agent's `tools` entries, for instance, are keyed by type in Terraform, as in `{ agent_toolset_20260401 = {} }`.

The right arguments come from each resource's page on the Terraform Registry, at https://registry.terraform.io/providers/anthropics/anthropic/latest/docs, or from `docs/resources/` in the GitHub repository `anthropics/terraform-provider-anthropic`. The same repository keeps working configurations in `examples/`. The author drops the script, starts from an example, and writes each agent's settings with the arguments that its resource page lists.